**Worked example: reading September spend from the legacy Get Per-User Cost endpoint**

An analyst at an organization on a Claude Enterprise plan wants to see who has spent the most since September 1, 2026. Her existing tooling uses the legacy report; a new build would use `GET /v1/organizations/analytics/cost`. Her API key has the `read:analytics` scope and goes in the `Authorization` header as a bearer token.

```bash
curl -G https://api.anthropic.com/v1/organizations/analytics/user_cost_report \
    -H 'anthropic-version: 2026-10-21' \
    -H "Authorization: Bearer $ANTHROPIC_API_KEY" \
    -d 'starting_at=2026-09-01T00:00:00Z'
```

Suppose one row includes these fields:

```json
{
  "amount": "41280.000000",
  "list_amount": "51600.000000",
  "currency": "USD",
  "cost_type": null,
  "token_type": null
}
```

The two amounts are strings counted in fractional cents. Dividing by 100 gives $412.80 after discounts and before credits, against a pre-discount list price of $516.00, a difference of $103.20.

A null `cost_type` marks a combined total. `token_type` is null too, because it is filled only where `cost_type` equals `tokens`. On such rows it reads `output_tokens`, `uncached_input_tokens`, `cache_read_input_tokens`, `cache_creation.ephemeral_1h_input_tokens` or `cache_creation.ephemeral_5m_input_tokens`.

She labels the figure provisional. Late-arriving events and reconciliation can revise values until roughly 7 days after the calendar month of the usage ends. By that rule September usage can move until about October 7, just as values for October 1 can change until about November 7.